Claude Compliance API integrations expose different data depending on the account type. On the Claude Platform, only activity events are made available to connected security and compliance tools. Claude Enterprise can provide both conversation content and activity events, once the organization's Primary Owner has turned on the Claude Compliance API and a tool is connected. Anthropic describes this difference in its Claude changelog.